An expected file may be missing when a program lists a Claude Managed Agents session's files right after the session turns idle. A short delay can explain it: output files sometimes need a few seconds before they are listed. The way to handle this is to retry the listing. For Go code on the Anthropic SDK, that means repeating the beta call `client.Beta.Files.ListAutoPaging` with `ScopeID` set to the session ID.